**Q: Explore can't edit files, so which built-in Claude Code subagent handles something like "find every caller of this function and update them"?**

That kind of task fits the general-purpose subagent. It's the built-in agent for complex research, multi-step operations and code modifications, and it has every tool available to subagents, unlike Explore and Plan, which exclude Edit, Write and NotebookEdit.

Claude delegates to general-purpose when a task requires both exploration and modification, when it takes complex reasoning to interpret results, or when it involves multiple dependent steps. Your example needs a search followed by edits, so it meets the first condition. By default, general-purpose runs on the parent conversation's model, following Claude Code's subagent model order.